**A 400 error when removing an organization admin**

A script tries to remove a member who holds the `admin` role in a Claude Console organization and gets a 400 response, even after switching credentials. That result occurs in a few organizations, where any credential produces the same error. Outside those few, Console admins are removable programmatically as long as the right credential authenticates the call. The interface that handles such removals is the Admin API.